**What billing changes shipped in Anthropic Go SDK 2.11.0?**

*Seeing `contract_spend_limit_reached` mentioned in a teammate's PR. Which Go SDK release knows about it, and is `billing_policy` GA?*

Both arrived in version 2.11.0 of the Anthropic Go SDK, dated 2026-11-17. `contract_spend_limit_reached` was added there as an error code on messages. The `billing_policy` request parameter was added with beta support, so it was not generally available in that release.

Two more billing-related error additions landed alongside them: the `user_profile_billing_not_authorized` code and a set of codes for linked billing refusals. Version 2.11.0 also introduced webhook events for external key failure and for external key recovery.